Agents, environments, vaults, vault credentials, skills, memory stores, and memories can be declared with the Anthropic Terraform provider on either Claude Models on Google Cloud (Anthropic managed) or Claude Platform on AWS. The matching types are `anthropic_beta_agent`, `anthropic_beta_environment`, `anthropic_beta_vault`, `anthropic_beta_vault_credential`, `anthropic_skill` and `anthropic_beta_skill`, `anthropic_beta_memory_store`, and `anthropic_beta_memory`, and each `beta_` type relies on a beta API. Deployments are narrower: of this pair of platforms, only Google Cloud lists `anthropic_beta_deployment`.